A dot where a hyphen belongs turns a working Claude API call into a 404 Not Found. Someone who types a version number the way it is spoken may end up with `claude-sonnet-4.6`, while the ID that the API recognizes is `claude-sonnet-4-6`. Avoiding the error means copying the exact ID out of the models documentation or using an alias, and one such alias is this value for `model`:

```json
{"model": "claude-opus-5-6"}
```